**Q: Still on Claude Opus 4.8. I'm guessing it's too old for the SDK's browser and computer toolsets, so I have to upgrade first?**

No upgrade is needed. Claude Opus 4.8 is supported by the browser and computer use toolsets, the Python and TypeScript SDK classes that pass Claude's calls to a browser or desktop driver you provide. It's one of three Opus models, with Claude Opus 5.5 and Claude Opus 5, listed on every platform that has the toolsets: the Claude API, Amazon Bedrock, Claude Platform on AWS, both Claude Models on Google Cloud offerings, and Microsoft Foundry whether hosted on Anthropic or on Azure. Support is in beta and goes through the Messages API. Claude Opus 5.6 is the Opus exception, because Amazon Bedrock and Microsoft Foundry (hosted on Azure) don't list it.